A customer support agent for a furniture retailer runs a sandbox script that asks Claude to classify each ticket, using a vendor's key. The agent reads the label before deciding on a reply, so the call can't simply become a nightly job.

In Claude Managed Agents (beta), a call made with another organization's key has to move out of a `limited` cloud sandbox. When the agent needs the result during the session, the replacement is a custom tool, which is a tool that the developer's own application runs.

Two properties matter. The tool should be narrow, for example one that only classifies a ticket. The application should also check the tool's input before making the Claude API call. The agent still gets its label mid-session, while the call now originates from the retailer's application rather than from sandbox code.